The permit desk at a solar installer wants Claude to attach roof drawings to a county web form. Its developer switches uploads on in Python, and the program stops before Claude opens a single page.

That failure is deliberate. In the beta browser toolset of the Claude Python and TypeScript SDKs, which connects models such as `claude-opus-5-5` to a browser, each action is a member. Two members, `file_upload` and `javascript_exec`, start disabled. Turning on either without a `confirm` callable, the approval function that the SDK consults, makes the constructor raise a configuration error.

```python
def confirm(context) -> bool:
    return ask_user(f"Allow {context.member}?")  # your own prompt

browser = MyBrowser(  # your driver; it implements file_upload
    backend,
    configs={"file_upload": {"enabled": True}},
    confirm=confirm,
)
```

A real prompt should also show the escaped page URL and input. Uploads that give a path or document ID are still refused until a `file_policy` is passed too.